The `ingest` and `read` roles split access to retained data in a customer-held Amazon S3 bucket for Enterprise Frontier Safeguards (EFS). `ingest` holds `s3:PutObject`, `s3:AbortMultipartUpload` and `s3:ListMultipartUploadParts` under `slab/`, `media/`, `safeguards-data/slab/` and `safeguards-data/media/`. It has no S3 grant to get or delete, and `slab-manifest/` is outside its reach. `read` holds `s3:GetObject` and `s3:GetObjectVersion`, plus `s3:ListBucket` and `s3:ListBucketVersions` restricted by an `s3:prefix` condition. Its scope is those four prefixes together with `slab-manifest/` and `safeguards-data/slab-manifest/`.